Sometimes there is nowhere to get numbers for a speedup under consideration in a Claude API application: the live documentation page fails to load, and no stored copy covers that change. Figures are then left out altogether, and the failed fetch is mentioned. The change can still be placed against the alternatives by how big its effect is likely to be, using only three relative sizes: largest, medium or small.